Running trivia nights over Zoom, a host named Sam finds that half the room sits in the scoring app's preview screen and never approves it. Sam asks the app's developer whether everyone can be made to approve it up front.

They can. Zoom meeting hosts can require all participants to authorize before using a Zoom App, according to the Guest Mode example in the Zoom plugin in Anthropic's knowledge-work-plugins repository. The requirement is configured in the Marketplace app settings, under the "Guest Mode" feature.

When it is enabled, two groups see the authorization prompt immediately: unauthenticated users, who are external guests with no Zoom account, and authenticated users, who have a Zoom identity but haven't authorized the app. This differs from the example's progressive pattern, where those participants get a restricted view with an authorize button to click.